**Putting only the answer into a shell variable**

A bakery chain's signage script needs one line of copy from Claude, stored in a variable for the next step. The author plans to install a JSON tool and read the first item of the response's content list.

Anthropic's `ant` CLI extracts fields itself through `--transform`, which takes a GJSON path, and position is the wrong thing to rely on. With `claude-opus-5-6`, the first content block can be a thinking block rather than the reply. The path `content.#(type=="text").text` picks the text block by its type. Adding `-r` (`--raw-output`) prints the string without quotes.

```sh
SLOGAN=$(ant messages create --model claude-opus-5-6 --max-tokens 1024 \
  --message '{role: user, content: [{type: text, text: "Write a one-line sign for our rye loaf."}]}' \
  --transform 'content.#(type=="text").text' -r)
```